**After an Inference hooks breaker trip, I assumed the Activity Feed would list every affected request plus a "recovered" event. I only find one entry. Why?**

One entry is what the feed is designed to hold. The circuit breaker in Inference hooks (Claude Enterprise) stops calls to your AI security server after sustained failures, and for as long as it is tripped, no per-request Inference hooks activities are written. The `inference_hooks_circuit_breaker_tripped` activity stands as the Activity Feed's record of that whole window, provided the Compliance API is enabled for your organization so that it can be recorded.

You won't find a recovery event either. When the breaker resets automatically, that reset goes unrecorded, whichever mode you use.